**Q: My Claude API agent paused twice in a row during a long web search task. To keep history short, I replace the earlier paused response with the newest one, and now I sometimes get a 400. Why?**

Replacing the earlier response is the likely cause. Responses with `stop_reason: "pause_turn"`, which the API returns when its server-side tool loop reaches the iteration limit, can depend on each other. A later response can open with the result of a tool call that was made in an earlier one. If you drop the earlier response, that tool call is missing from `messages`, and the API returns a 400. Keep every paused response: append each as its own new assistant message, unchanged, before you send the next request.